**Incident review (illustrative): the dashboard stayed green**

**Summary.** A Python service on the Claude Messages API, calling Claude Opus 5.6, left some users without answers while its error-rate chart showed nothing unusual.

**Cause.** Safety classifiers had declined those requests. A refusal arrives with HTTP status 200 and `stop_reason` set to `refusal`, so error rates don't include it. The service was meant to fall back, that is, to send refused requests to another model. It read that choice from a cached setting shared across the service, and the setting had drifted. Requests went out with no fallback, and nothing raised an error.

**Fix 1: move the setting.** Fallback is now set on each request instead of through a shared flag or cached value.

**Fix 2: keep two counts.** The service logs every refusal and every response that a fallback model served. An alert watches the gap between those numbers. The refusal half looks like this:

```python
response = client.messages.create(
    model="claude-opus-5-6",
    max_tokens=1024,
    messages=[{"role": "user", "content": question}],
)

if response.stop_reason == "refusal":
    details = response.stop_details
    explanation = details.explanation if details else None
    print("refusal:", explanation or "no explanation")
```

**Separate finding.** A few user reports involved replies in which the model declined in ordinary text. Neither fix changes those. Such an answer doesn't trigger fallback, and the check above tests only for the `refusal` stop reason, so the team tracks these reports apart from classifier refusals.